A cycling club's volunteer developer plans a web assistant that researches routes and gear. Half the members say they will only use it on WhatsApp, the younger riders live on Discord, and she dreads maintaining three separate bots.

The Chat SDK quickstart for Claude Managed Agents (beta) is built so that the channel can change without a new handler. It lives at `managed-agents/chat-sdk` in the `anthropics/claude-quickstarts` repository and ships as a browser chat made with Vercel's Chat SDK. Swapping the Chat SDK adapter moves the same handler to Slack, Teams, Discord or WhatsApp.

She can begin with the browser version, where each conversation is one persistent session running the agent loop server-side. To reach members on Discord or WhatsApp later, she replaces the adapter and keeps the handler.